**Q: Where should my Zoom Video SDK Linux bot's raw audio and video captures go? Do I need to make folders first?**

Create them yourself as part of runtime setup. For raw data capture with the Zoom Video SDK for Linux, the partner-built Zoom plugin's guide says to make the output directories relative to the binary's location:

```bash
mkdir -p bin/output/audio bin/output/video
```

That single command produces one folder for audio and one for video, both under `bin/output`. In the guide's project layout, `bin/` is the build output directory, so the capture folders end up next to the binary.